**To cut latency I'd like to start executing my tools the moment each `tool_use` block shows up, even mid-pause. Allowed?**

No. With Resumable Messages (beta) enabled on the Claude API, client tools, the ones your own code executes, run only when `stop_reason` is `tool_use`. A pause isn't that signal.

While the turn keeps pausing, treat a complete `tool_use` block like any other complete block: send it back with the rest when you resume, and attach no `tool_result` to it. A pause can also land in the middle of a tool call, leaving that call incomplete. Don't parse it and don't run it. Execution starts once a response in the turn stops with `tool_use`.